**Handling variants, stock-outs, and oversized families**

If a shopper picks a variant that is out of stock, the cart call `add_to_cart` raises `Unavailable` and names sibling variants that are in stock. Where a family exceeds the size limit, its leading option is used to split it. Both behaviors rest on a family shape (`options` plus `variants`, each variant holding `option_values` and `variant_of`) mapped from the platform by the table in `docs/backends.md`. A docstring records the object-to-shape mapping and the id of a one-variant product. The commerce-builder plugin's `/scaffold-commerce-agent` command requires this shape from `get_product_details` and `get_listing` on the anthropics/commerce-agents packages.